Before starting a long data cleanup on his department's Linux server, Kwame wants to know whether he can close his laptop and leave Claude working through the evening. He has no root access and didn't configure the server.

Claude Desktop tells him directly. On a host where an administrator has set an unattended time limit, an SSH remote session starts with a line such as this:

"This host stops Claude Code after 1 hour when no one is connected."

The line states how long the Claude Code engine on the host may run with no connection from Claude Desktop. A turn that is still running at the limit is lost, so for a longer job Kwame should keep Claude Desktop connected, because the count doesn't run while it is. Administrators can set this limit on Linux hosts, and it requires Claude Desktop 6.6395.0 or later on each connecting device.